**I'm new to equity research. Once I have multiples from past acquisitions, can I just multiply them by my company's numbers and call it done?**

Not according to the valuation-methodologies reference in the initiating-coverage skill, which belongs to the equity-research plugin in Anthropic's anthropics/financial-services repository. When applying precedent transaction multiples (valuation ratios taken from prices paid in M&A deals) to a target company, it asks for three further steps. First, adjust for differences in transaction rationale, meaning the reason each deal was done; its sample table lists "Market consolidation" and "Strategic fit" as rationales. Second, consider market conditions at the time of the deals against current conditions. Third, weight recent transactions more heavily than older ones. It also notes that these multiples typically include a control premium.